A legal team administrator wants to see how a keep-your-records notice is laid out and how the blanks are marked. The `/legal-response` skill in Anthropic's Legal Productivity Plugin includes an example litigation hold template, which opens this way:

```
Subject: LEGAL HOLD NOTICE - {{matter_name}} - Action Required

PRIVILEGED AND CONFIDENTIAL
ATTORNEY-CLIENT COMMUNICATION

Dear {{custodian_name}},
```

The notice tells the custodian, the person who needs to preserve material, to preserve all related documents and electronically stored information (ESI), effective immediately. It says not to delete, destroy, modify or discard potentially relevant materials, and it asks for acknowledgment of receipt by `{{acknowledgment_deadline}}`. Double braces mark variables in the skill's example templates. The example for data subject requests uses `{{requester_name}}` and `{{response_deadline}}` in the same way. Generated notices are not legal advice and should be reviewed by qualified legal professionals before sending.